A code reviewer flags a pull request for a ski-resort lift-status bot written in Go. The author handled failures in the outer loop but discarded the inner error with `_`, so a problem reported partway through a response would pass unnoticed.

The bot uses the streaming form of the Claude Go SDK's beta tool runner, created with `NewToolRunnerStreaming`, which runs tools for Claude while exposing each response as events. Both levels of iteration return an `err`, and both get checked:

```go
for events, err := range runner.AllStreaming(ctx) {
	if err != nil {
		log.Fatal(err)
	}
	for event, err := range events {
		if err != nil {
			log.Fatal(err)
		}
		fmt.Println(event)
	}
}
```

The outer range produces one event stream per API call, so a question that involves a tool lookup passes through it more than once. The inner range produces the individual events of that call.